**Screen-share transcript: correcting an existing Claude Console app entry**

*Mei administers Google Workspace and has the **Service Settings** privilege. Tom runs a project on Claude Models on Google Cloud (Anthropic managed). Mei is sharing the Google Admin console.*

**Mei:** I'm in **Security > Access and data control > API controls**, and I've clicked **Manage App Access**. Do you have the client ID for the search?

**Tom:** You can skip the search. The Claude Console already appears under **Configured apps**, so point to it and click **Change access**. Had it been only a request from someone, you'd click **Apps pending review** instead of **Manage App Access**, point to the app, and click **Configure access**. Both lead to the same **Scope** and **Access to Google data** choices.

**Mei:** Scope first. Who needs covering?

**Tom:** The people with `roles/claude.admin`. They're in two organizational units. Click **Select org units**, then **Include organizations**, check both units, and click **Select**. The alternative is keeping the top unit selected, which covers the whole company.

**Mei:** The data level is on **Trusted** right now. Is that wrong?

**Tom:** It's the last resort. **Trusted** allows all Google services, restricted ones included, and doesn't keep the app to the scopes it requests. It's for when neither other level can be used.

**Mei:** And the other two?

**Tom:** **Specific Google data** permits only the scopes that you list. **Limited** permits only unrestricted Google services and suits organizations that don't restrict any.

**Mei:** We restrict none, so **Limited**. Can you test it now?

**Tom:** I can try, but a failure today wouldn't settle anything. These changes can take up to 24 hours.